After an agent finishes reviewing hundreds of documents through a workflow run, the transcript of its session remains. A workflow run executes a program that the agent wrote to run many agents, and the beta feature behind it is dynamic workflows. In Claude Managed Agents, a transcript persists until you delete it, with or without that feature, because a session is a stateful resource.